Anil reviews access configuration for a fintech team. A colleague's draft federation rule for the Claude API has exactly one check: the token's issuer claim must equal the URL of the issuer that the rule already trusts. Anil wants to know whether that counts as a real restriction.

It doesn't. A `FederationRuleMatch` object, which determines whether an incoming JWT qualifies, needs at least one of `subject_prefix`, `claims` or `condition`. The draft does populate `claims`, but an `iss` entry there that equals the issuer's own `issuer_url` narrows nothing, so the Claude API does not treat it as sufficient.

Anil sends the draft back with the options: add a `subject_prefix` that isn't wildcard-only like `*`, add another `claims` entry, or add a `condition`. Adding only `audience` would not fix it, since `audience` is not one of the three qualifying fields.